**Q: Some artifacts won't go on my Claude profile. What's excluded, and is there a cap?**

A Claude profile, the page at claude.ai/u/your-username that is in beta on Ultra plans, holds up to 100 artifacts. These can't be added:

- Artifacts from Team and Enterprise organizations
- Copies of other people's artifacts, unless the original is public or you were invited to edit it
- Some older copies
- Some artifacts that other people edited

Shared editing access can also get in the way. If other people can edit the artifact, you may need to remove their access first and then add it. Check your plan as well, since adding artifacts is available on Ultra plans.